BambooHR's Claude marketplace listing shows tools that concern employees and datasets. The employee tools it lists include `get-employee`, `get-employee-table-data` and `get-employees-directory`. The dataset and field tools include `get-data-from-dataset-v2`, `get-fields-from-dataset-v1-2` and `get-field-options-v1-2`. Claude has these available when BambooHR is connected, and they run under the connecting user's account access.